Players of a text-adventure game chat with characters voiced by Claude, and the Go server keeps a notebook-style log matching timestamps to chat sessions. When a player reports a strange scene, the developer compares times by hand to guess which traced call belonged to that session.

The Anthropic Go SDK accepts an OpenTelemetry conversation ID, a string such as `"conv_42"`, on a single call. It is given as a request option, placed after the parameters in `client.Messages.New`:

```go
message, err := client.Messages.New(ctx, params, option.WithOpenTelemetryConversationID("conv_42"))
```

Because `option.WithOpenTelemetryConversationID` is a request option of that one call, the server can pass each session's own identifier while reusing the same client, and it supplies the option again on each call that should carry the ID. The call is traced only if a tracer provider is in place beforehand.